Every night, an online bookstore sends thousands of titles to Claude in one batch to get short catalog summaries. Each morning a few crime novels have no summary because those requests were refused. The developer has been pasting the missing titles into a script one by one, and has considered rerunning the whole job.

Claude Platform has a pattern for retrying refused batch requests, and it uses two batches. A batch is a group of requests submitted together, and a refused request is one that the model declined. First, go through the batch's results and find the refused requests. Then send those requests to another model in a second batch. For the bookstore, the second batch holds just the refused titles and is directed at a different model from the one used overnight, so completed summaries need no resubmission.